**Six ways to answer a cease-and-desist letter**

A recipient can comply quickly, negotiate, firmly reject the claim, ignore it while preserving, pre-empt it with a declaratory judgment action or cancellation, or file to cancel the sender's mark at the TTAB or invalidate their copyright registration. These are labeled A through F in that order. Claude is asked to lay out 4-5 options with their tradeoffs and to back one recommendation with a specific two-sentence rationale. The list is step 4 of receive mode in the cease-desist skill, from the ip-legal plugin in Anthropic's claude-for-legal repository.